Quality and Supply Chain need different things after a supplier causes a defect, so each gets its own page. The NCR (nonconformance report), containment plan and 8D corrective action go to Quality. The RFQ (request for quote), a list of missing items and the candidate suppliers, marked for any single-source risk, go to Supply Chain as the supplier signal and sourcing package. An escape notification draft is added if parts reached a customer, and each supplier gets a cover email. This split into two distinct artifacts is how the Claude for Manufacturing skill `supplier-escape-to-alternate-source` delivers one run.